Converting a synchronous Claude script to async Python takes three edits with the Anthropic Python SDK. Put `await` in front of `client.messages.create(...)`, move that call into `async def main()` launched by `asyncio.run(main())`, and construct the client from `AsyncAnthropic` in place of `Anthropic`. The example sends one user message to `claude-opus-5-6`.

```python
import asyncio
from anthropic import AsyncAnthropic

client = AsyncAnthropic()


async def main() -> None:
    message = await client.messages.create(
        model="claude-opus-5-6",
        max_tokens=1024,
        messages=[{"role": "user", "content": "Hello, Claude"}],
    )
    print(message.content)


asyncio.run(main())
```